# Annotated cover note for sending EFS key instructions

A company that serves its own customers through Claude Platform can let a customer bring an encryption key under Enterprise Frontier Safeguards (EFS). The step is optional. The company copies or downloads a template called `customer-key-setup.md`, edits it and sends it. During the beta, the company talks to its Anthropic account team before registering any customer's key. Here is a sample note to accompany the file.

> Hello Priya,
>
> The attached instructions explain how to create a new key in AWS KMS, Google Cloud KMS or Azure Key Vault. You send us its details, we register it with Anthropic, and Anthropic uses it to encrypt certain data at rest.
>
> This key is separate from the key on your bucket. It protects only data written after it takes effect.
>
> Your cloud's guide has parts headed "In Claude" and steps in the Claude Console. Skip them, because we do those. If the guide tells you to contact Anthropic, write to us.
>
> Please return the key's ARN (AWS), the key's full resource name (Google Cloud), or the vault URI, key name and tenant ID (Azure).

**Before pressing send.** The template needs three edits. Every `<ORGANIZATION_UUID>` becomes the UUID of the organization that carries customer traffic. Every `<USER_PROFILE_ID>` becomes the ID of Priya's user profile, which Anthropic approved after her company was onboarded. Together, those two IDs tie the key to her account with the sender. The third edit is a return address: the template doesn't say where the key details should go, so the sender adds that.